Thirty-six characters make up the object ID of an Azure managed identity, and Microsoft Entra writes it into `sub` as a fixed-length canonical GUID. A prefix of that full length can therefore fit only one such subject. Workload Identity Federation rules for the Claude API can rely on this in addition to the `claims` map or instead of it, provided the behavior is understood as a trait of Entra's subjects rather than of prefix matching overall. The federation rule field involved is `subject_prefix`.